On her laptop, Mei's Claude Agent SDK script works fine. On a freshly set-up build machine, the same script reports its local MCP (Model Context Protocol) server as `"failed"` in the `init` message. She hasn't changed any code.

Two common causes of a `"failed"` status fit a move between machines. The first is missing environment variables: every token and credential the server requires has to be set. For a stdio server, which runs as a local process, the `env` field in the server's configuration must match what that server expects.

The second is a server that isn't installed. When the configuration launches the server with `npx`, as in `command: "npx"`, the package named in `args` must exist and Node.js must be in the PATH. Mei checks the credentials on the new machine first, then confirms that Node.js is on its PATH.